**Choosing which models appear in the Claude Desktop on 3P picker**

An administrator of Claude Desktop on third-party (3P) who wants the picker to offer a specific set of models writes out their IDs, each spelled exactly as the provider expects it. Amazon Bedrock takes a form like `us.anthropic.claude-sonnet-5`, while Google Cloud's Agent Platform takes `claude-sonnet-5`. The list belongs in the `inferenceModels` key, shown here for Google Cloud's Agent Platform:

```json
{
  "inferenceModels": ["claude-sonnet-5"]
}
```